During OAuth sign-in to an MCP tunnel connector in Claude Enterprise, the member's browser opens the sign-in URL. Tunnel hostnames accept connections only from Claude, so a browser can't load one, and an address under `tunnel.anthropic.com` isn't allowed for this URL. Use a public or corporate-network `https://` address with the host and port that browsers actually call, like `https://sso.example.corp/authorize`. In the Tunnel OAuth configuration, it goes in **Authorization endpoint**.